Before her team adopts Anthropic's terminal coding assistant, Ruth, an engineering manager at a furniture retailer, wants a simple answer for her developers: what information does the company gather while they work with it?

Anthropic addresses this in the README of the anthropics/claude-code repository, under "Data collection, usage, and retention". It says that when people use Claude Code, its agentic coding tool, Anthropic collects feedback. According to the README, that feedback includes three kinds of data:

- usage data, such as code acceptance or rejections
- associated conversation data
- user feedback submitted via the `/bug` command, which reports issues from within Claude Code

Ruth can tell her team that "feedback" here covers more than the reports they choose to send, since accepting or rejecting code counts as usage data. For how the data is used, the README refers readers to Anthropic's data usage policies.